Oyelaran shows a "context used" meter for a long-running coding agent. He always reads the last item in the per-step usage list, and sometimes the meter shows only a few thousand tokens.

In the beta Messages API (`POST /v1/messages`), that list is `usage.iterations`. He should calculate the context window size from the last `message` entry and never from a `compaction` entry, even when it comes last. Compaction is the server-side request that summarizes the context being closed, and its entry reports only that operation's tokens. Closing a ~200k-token context can report just a few thousand. Those tokens are not included in the top-level `usage` fields. When an input-token trigger is in effect (the default, 150,000 tokens unless configured otherwise), each `compaction` entry closes a context that reached at least that threshold. The context can exceed it by the final iteration's output and tool results.